**Q: We'd like to turn on `disableNonessentialServices` in Claude Desktop, but I heard it breaks charts and Mermaid diagrams in artifacts. Still true?**

Not since Claude Desktop v2.37337.1 (2026-10-13). For third-party (3P) deployments, that release changed `disableNonessentialServices` so that it no longer turns off Chart.js, Grid.js, and Mermaid in artifacts. Those three libraries now come with the app. What you heard describes earlier versions, where the setting did turn them off. On v2.37337.1 or later, you can use the setting without it disabling those three libraries in artifacts.